**I uploaded my answer to an EFS review case, but Anthropic apparently can't read it. What should I check?**

Check the encryption first. A response in an Enterprise Frontier Safeguards (EFS) bucket has to be written under `review-responses/` with the bucket's default encryption. Anthropic cannot read one that was encrypted under another KMS key, so remove any setting in your upload that picks a different key.

The person or role writing responses needs `s3:PutObject` on `review-responses/*`, along with `kms:GenerateDataKey` and `kms:Decrypt` on the bucket's key. Those permissions go in that user's own IAM policy.